**A blank "before" value for Anthropic's emails**

Kwame, an office administrator at an architecture studio, keeps a spreadsheet of changes to the studio's Claude settings, filled by a script. One row about mail from Anthropic shows an empty "before" cell, and he reads it as "off". That reading is wrong.

The row comes from the Claude Compliance API endpoint `GET /v1/compliance/activities`. Within a `ClaudeOrganizationSettingsUpdated` activity, the `updates` entry of type `email_updates_from_anthropic_enabled` records a change to the organization's "Email updates from Anthropic" setting:

```json
{
  "type": "email_updates_from_anthropic_enabled",
  "previous_value": null,
  "current_value": false
}
```

`previous_value` is the setting immediately before the change. When it is null, the organization had never set it, and the default applied, which for this setting is on. Kwame's script should display a null `previous_value` for this type as "on (default)".